Claude answered all five trial prompts from a recipe-scaling tool, and the developer still can't say whether the storage side is working for the bakery chain being onboarded. She has the bucket browser open and doesn't know where to look.

When a platform holds the bucket for Enterprise Frontier Safeguards (EFS) on Claude Platform, the evidence is new objects under one of two prefixes: `slab/` or `safeguards-data/slab/`. They follow harmless test requests that carry the customer's user profile ID through the workspace with EFS on. If no objects arrive, the next step is the set of checks for the bucket type, either Amazon S3 or Cloud Storage. If they do arrive, she waits 10 minutes after the first one before sending real traffic. This test isn't the one to use when another workspace already sends data to that bucket.